# Claude Design questions from Team and Enterprise admins

**How can we get designs out of Claude Design, for archiving or for other tools?**
Four export formats are supported: HTML, PDF, PNG, and ZIP. A design can also be handed off to Claude Code or sent to partner tools.

**Is there a maximum number of people we can bring in at one time?**
No strict limit exists. The recommendation is nevertheless to onboard in phases, which helps ensure quality and successful adoption across the organization.

**Some colleagues used the standalone version of Claude Design. What happened to it?**
The standalone version closed on December 14, 2026. Projects that haven't moved can be moved or downloaded from the Artifacts page in Claude.

**Once a project has moved to Claude, is it kept indefinitely?**
Not necessarily. If your organization has a retention period that covers artifacts, a moved project or design system can be permanently deleted when nobody opens it for that period. This holds both for items that move now and for items that have already moved.

**We use the HIPAA-ready configuration. Does our BAA cover moved work?**
It doesn't. Moved projects and design systems aren't covered under your business associate agreement (BAA), so keep protected health information (PHI) out of them.

**What will our engineers receive from a finished design?**
Teams can export design intent for use with Claude Code or with an existing development workflow. Before that hand-off, the design can be refined by annotating it with inline comments on the canvas and asking Claude to implement the changes.